A numbered list of clicks in Ads Manager, such as opening the Campaigns tab, choosing the campaign, editing its budget and publishing, can close an approval block in place of "Proceed?". Everything above that line stays the same: one change at a time, stated in dollars, in the usual block. Claude is then to offer a follow-up in two weeks that reads the next export. This is how CSV mode works in the ad-manager skill's Change Playbook, part of Anthropic's small-business plugin.